A production metric that moves outside its normal range can send the software development lifecycle (SDLC) back to planning. In the Claude Academy course "The AI-native SDLC playbook", the deviation is turned into a fresh version-controlled file that briefly records what is wanted, the reason, and the constraints. Planning begins again from that file, which is a new intent.md.